**Code review: every mapped Security posture event has `severity_id: 1` hardcoded. Bug?**

It is intended. Anthropic's mapping from Compliance API Security posture activities to the Open Cybersecurity Schema Framework (OCSF) 1.6.0 sets `severity_id` to `1`, meaning Informational, on all events. No activity field changes it, so an attestation with `action` `cleared` gets the same value as one with `action` `attested`.

```json
{ "severity_id": 1 }
```

How urgent something is gets decided elsewhere. When an event should trigger an alert, the detection rule that raises the alert sets its priority, and the stored event stays Informational.